AI Fluency for Scientists is a course on Claude Academy, currently labeled beta. It is a structured program that teaches scientists how to approach their work in an AI-fluent way. The course contains 40 lessons and takes about 3 hours in total. Finishing it does not earn a completion badge.